`{}` in the `tags` field of a Compliance API chat has several possible meanings for a Claude Enterprise organization. The chat may have no tags. It may also be in a project, be deleted (with `deleted_at` set), or belong to an organization that isn't eligible for tags, among other cases. The field is never `null`, and it never holds a project's tags. A chat that moves out of its project shows its own tags again.